**Reference card: five clocks in the Anthropic Go SDK**

An *attempt* is one try at a request, and a *call* is the first attempt together with its retries. A *stream* is a response delivered incrementally, as from `client.Messages.NewStreaming()`.

| Clock | What it measures | Default | How to control it |
|---|---|---|---|
| Non-streaming Messages timeout | One attempt | 10 minutes | `option.WithRequestTimeout()` sets a per-retry timeout |
| Response header wait | One attempt, on any Claude API request | At most 10 minutes with the default HTTP client | `option.WithHTTPClient()` with your own client |
| Stream idle limit | Silence after a stream has started | 5 minutes without data | `option.WithStreamIdleTimeout()`; `0` removes the limit |
| Per-retry timeout | Each retry | Set by you | For example, `option.WithRequestTimeout(20*time.Second)` |
| Context timeout | The whole call | Set by you | `context.WithTimeout()` |

**Notes**

1. The two 10-minute defaults place no ceiling on how long a stream may run in total. A context with a timeout is the tool for bounding an entire call.
2. Retries do not reset the context deadline. With `ctx, cancel := context.WithTimeout(context.Background(), 5*time.Minute)` and `defer cancel()`, passing `ctx` to `client.Messages.New()` gives all attempts five minutes between them.
3. The header wait survives a custom request timeout. To wait beyond 10 minutes for headers, combine `option.WithRequestTimeout()` with a client of your own, such as `&http.Client{}`.
4. The idle limit can be changed on the client or on a single request.

```go
client := anthropic.NewClient(
	option.WithStreamIdleTimeout(0), // streams have no idle limit
)
```